**Checking the platform and model before summarizing asynchronously**

A team can have Claude summarize history without stopping the conversation on the Claude API, Amazon Bedrock, Amazon Bedrock (bedrock-runtime), Claude Platform on AWS, Claude Models on Google Cloud (Google managed), or Microsoft Foundry, whether hosted on Anthropic or on Azure. All of them offer it in beta through the Messages API. The model list varies, so the model and platform need checking together: Claude Mythos 5 is listed on Amazon Bedrock but not on Amazon Bedrock (bedrock-runtime). The capability is background compaction, which needs the `compact-2026-09-04` beta.